**Two defenses for a claim brought late**

A defendant arguing that a claim came too late has two baseline checklists to work from. The equitable one needs only two showings, namely that the plaintiff delayed unreasonably in asserting the claim and that the delay prejudiced the defendant; this is laches. The other needs three: which limitations period applies, the specific date of accrual including any discovery-rule or tolling analysis, and a filing date after the period ran; this is the statute of limitations defense. Anthropic's claude-for-legal repository keeps both in the element templates of its claim-chart skill, as starting points and not as controlling law.